Last week a car-wash franchise's revenue assistant ran fine. Then a developer made the sales lookup callable only from Claude's scripts, left an old `tool_choice` line that names the lookup, and requests began returning HTTP 400 `invalid_request_error`.

The lookup now uses programmatic tool calling, which lets Claude's code call tools in a code execution container with tool version `code_execution_20260120` or later. The error appears when `tool_choice` names a tool whose `allowed_callers` lacks `"direct"`. There are two fixes.

The first is to add `"direct"` to that tool's callers:

```json
"allowed_callers": ["direct", "code_execution_20260120"]
```

The second is to remove the tool from `tool_choice` and let Claude call it from code. The franchise wants totals across all locations computed in a script, so the second fix suits it. In either case, `tool_choice` cannot force a programmatic call of a particular tool.